**Rule 1 of the handoff contracts: no transformation step in between**

"No transformation step in between" is the first rule that every handoff contract in the Claude for Manufacturing plugin follows. It means that the producing skill emits exactly what the consuming skill reads. Where a translation layer appears, one of the two skills has the wrong shape, and the fix belongs in the skill, not in a converter. The rule is stated for the downtime record specifically and holds for every contract in `shared/contracts/`.